Misses, in the `Prompt cache (main)` line of Claude Code's `/usage` (v2.1.251 or later), are requests that re-processed content the prompt cache already held. The line gives the time of the last miss and how many tokens those requests wrote back to the cache:

```text
2 misses (last 6m 10s ago, 310.2k tokens re-cached)
```

In v2.1.260 or later, the line also names a likely cause for the last miss when Claude Code can identify one, for example `likely cause: tool definitions changed`.